**During a drain, why does a Claude Code self-hosted runner count a session as busy for a few seconds after its turn has finished?**

The session's process still has to report the turn's end to Anthropic, and the runner counts the session as busy for the `--drain-wait-sec` drain while it does. `SELF_HOSTED_RUNNER_POST_TURN_SETTLE_MS` caps that hold, with a default of `7000` milliseconds.

The runner reads this setting from the environment only, and it requires Claude Code v2.1.275 or later. You can change the cap, but you can't turn the hold off: `0` or an unusable value falls back to the default. Self-hosted environments, where runners execute Claude Code cloud sessions on your hosts, are in public beta on Team and Enterprise plans.